**Q: I do data work in Jupyter all day and I'm building a helper with the TypeScript Agent SDK. Can Claude add, change or remove individual cells?**

All three are supported through the `NotebookEdit` tool, which edits cells in Jupyter notebook files. `NotebookEditInput` requires two strings, `notebook_path` and `new_source`. Three fields are optional: `cell_id` is a string, `cell_type` is `"code"` or `"markdown"`, and `edit_mode` is `"replace"`, `"insert"` or `"delete"`.

```typescript
type NotebookEditInput = {
  notebook_path: string;
  cell_id?: string;
  new_source: string;
  cell_type?: "code" | "markdown";
  edit_mode?: "replace" | "insert" | "delete";
};
```

The type marks `new_source` as required whichever `edit_mode` is chosen.